**Briefing: the Azure Cosmos DB Assistant plugin**

Azure Cosmos DB Assistant is a plugin that appears in the Claude plugin marketplace on claude.com. Its page is at https://claude.com/marketplace/plugins/azure-cosmos-db-assistant, and it concerns one database product, Azure Cosmos DB.

*How it is described.* The marketplace listing sums the plugin up in one line: "Expert assistant for Azure Cosmos DB — data modeling, query optimization, performance tuning, and best practices." The word "expert" is the listing's own characterization of the plugin.

*What it covers.* Four subject areas are named in that description, in this order:

1. Data modeling, which means deciding how data is structured in the database.
2. Query optimization, which means making requests for data run more efficiently.
3. Performance tuning, which means adjusting a database so that it performs better.
4. Best practices, which means the recommended ways of working with the product.

All four areas are tied to Azure Cosmos DB, the only database that the description of Azure Cosmos DB Assistant names.

*Installs.* Alongside the description, the marketplace page shows an install count for the plugin, which stood at 1,644 when the page was recorded.